**Q: Where do competitors and industry size show up in a datapack-builder workbook? Is it all tables?**

They appear on Tab 7, Market Analysis, which is a mix of narrative text and tables. The datapack-builder skill, one of the deal-materials skills in Anthropic's Investment Banking plugin, uses this tab for industry context and competitive positioning. It tells Claude to cover market size and growth trends, an overview of the competitive landscape, market share analysis, and industry benchmarks with peer comparisons. The regulatory environment is added if relevant. One citation rule is attached to the tab: Claude must cite sources for the market data that it reports.